**Q: Pass/fail grades miss things like an awkward tone. With skill-creator in Claude Code, can I read the outputs myself and leave comments that count for something?**

Yes, through the review viewer. The skill-creator plugin opens an HTML report in which you inspect every output from the evaluation and record qualitative feedback on it. Those notes are more than a record for you, since the next iteration of the loop reads them. If an output passes its assertions but still isn't what you wanted, for instance a summary that is accurate yet too long, the review viewer is the place to say so.